# Rows, not buckets: the data model of the Usage and Cost Analytics API

The legacy Usage and Cost API treated time as the outer structure of a report. Its `data` field listed time buckets from oldest to newest, kept buckets in which nothing happened, and gave each bucket a `results` list whose entries mixed dimensions and metrics at one level. The Usage and Cost Analytics API, which is in beta, makes the row the unit. Each element of `data` carries its own `starting_at` and `ending_at`, keeps dimensions such as model in a `group` object, and keeps metrics in a `usage` object (usage endpoint) or a `cost` object (cost endpoint). Rows are ranked by `order_by`, and a combination with no usage or cost produces no row.

Three consequences follow.

**Time is optional.** The parameter `time_bucket_width` replaces `bucket_width`. The old parameter defaulted to `1d`; the new one has no default, so leaving it out yields totals for the whole range, and daily rows require `time_bucket_width=1d`. The usage endpoint keeps the widths `1m`, `1h` and `1d`, and the new cost endpoint also takes `1m` and `1h` buckets along with every filter.

**Pages are measured in rows.** `limit` used to count time buckets. It now counts rows, from 1 to 1,000, with a default of 20. A report's page count therefore depends on how many combinations hold data.

**Rows carry more.** Both endpoints report `requests`, and usage rows add `total_tokens`; the legacy API had no request counts. Code execution, absent from the legacy usage report, now shows up as usage rows with `model: null`, so code that reads `group.model` must accept a null.